The owner of a small résumé-editing service keeps a close eye on spending. Her app resends declined requests to a backup Claude model, and she wants proof that the credit for such a retry was applied. So far she has been comparing monthly totals by hand, which says little about any single request.

Her app uses client-side fallback, the beta SDK middleware on Claude Platform that retries a refused request on listed fallback models. Whether the fallback credit applied can be checked in the usage part of the response, in this field:

```
usage.fallback_credit
```

The check is made on a non-streaming response. Since her editor normally streams its suggestions, she sends a test request with streaming turned off. When that request is refused and retried on a fallback model, she reads `usage.fallback_credit` from the result.